A reply containing a fenced `json` block, or one tagged `svg` or `html`, can be previewed straight from the transcript of a hill-climbing eval. The block has to be in the `content` of an assistant turn, that turn must have no `attachments` list, and the report must be the claude-api skill's full viewer rather than the lite one. When those conditions hold, the viewer automatically supplies a control labelled "> Render" for the block.